**Q: STACK.md in oncall-kit. What is it, and when does it get written?**

In anthropics/oncall-kit, `STACK.md` is a capability → connection map: it records which connection or channel supplies each on-call capability, such as metrics or logs. The fictional run1-webshop example shows it as the output of Phase 0, called Discover, and a comment in the file says that it was written at the Phase 0 gate. A header line records the generation date, the channel and what did the probing:

```
Generated: 2026-06-02 · Channel: #checkout-oncall · Probed by: oncall-setup
```

In that fictional run, Phase 0 took about 10 minutes and the channel had four connections.